Seeing a 3D scene, a 3D model or an animation directly in a conversation with Claude is the use that one marketplace plugin describes for itself. Its listing says that it generates this content as well as displaying it, and labels the viewer as interactive and as a demo. The plugin is named Three.js 3D Viewer.